**Learning that a Zoom meeting's RTMS stream is ready**

An app finds out through a webhook that the RTMS stream for a Zoom meeting is ready. The notification identifies the account in `account_id` and nests the remaining details in `object`: the meeting (`meeting_id`, `meeting_uuid`), the host (`host_id`), the stream (`rtms_stream_id`), a WebSocket address in `server_urls` such as `wss://rtms-sjc1.zoom.us/...`, and an auth value in `signature`. The Zoom plugin's RTMS webhooks reference documents this notification under the event name that appears at the top of the body:

```json
"event": "meeting.rtms_started"
```